**Q: Are ToolUniverse's tools run locally or called remotely?**

Both. ToolUniverse, the scientific tool ecosystem that Claude can use through a desktop extension in the Claude Desktop App, standardizes how tools are used. The AI scientists built on it, meaning AI agents that do research work with human researchers, discover tools and execute them by two routes. One route is local Python functions. The other is remote services that are served through MCP, the Model Context Protocol. This standardized design also makes each step of a research workflow open to inspection.